`/voice` is the Claude Code command that controls voice dictation, and it accepts an optional mode argument.

| Command | Effect |
| :- | :- |
| `/voice` | Toggles dictation on or off and keeps the current mode |
| `/voice hold` | Enables hold mode (record while a key is held) |
| `/voice tap` | Enables tap mode (tap to start, tap to send) |
| `/voice off` | Disables dictation |

Enabling dictation makes Claude Code run a microphone check. On macOS, the check triggers the system microphone permission prompt for your terminal if that permission has never been granted.